An admin console written by Mei in TypeScript shows an empty session list, although her serverless agents have been chatting all day. The console reads its own disk, and the functions don't share a filesystem with it.

The TypeScript Claude Agent SDK addresses this with a `SessionStore`, an adapter that mirrors transcripts to a shared backend. These functions accept a `sessionStore` option and, when it is provided, operate against the store instead of the local filesystem:

- Running: `query()`, `startup()`
- Reading: `listSessions()`, `getSessionInfo()`, `getSessionMessages()`
- Managing: `renameSession()`, `tagSession()`, `deleteSession()`, `forkSession()`
- Subagents: `listSubagents()`, `getSubagentMessages()`

Mei passes the adapter as `sessionStore` to `query()` in the agents, then passes an adapter for the same backend to `listSessions()` and the other calls in the console. `listSubagents()` also requires the adapter to implement `listSubkeys`.